**Q: Where's the setup checklist in the Claude for Government org admin portal? Can't find it.**

It is called Readiness and it sits under Settings. In the Claude for Government organization admin portal, go to **Settings > Readiness**.

That opens your organization's Readiness page, which lists what the organization still needs before members can use Claude and where each item is resolved. The page is intended for organization owners. Tenant administrators have a separate tenant Readiness page that shows the checklists of all organizations together, so the **Settings > Readiness** path described here is the one an owner uses for their own organization.